**Planning a sidecar that watches the projected token file and renews Claude API credentials for our long-running Kubernetes workers. Any design tips?**

You can drop the sidecar, because the Anthropic SDK covers both jobs under Workload Identity Federation (WIF), the mechanism that trades a Kubernetes service account token for an Anthropic access token. The SDK rereads the projected token from disk on every exchange, and it refreshes the Anthropic access token automatically.

This works once the pod's environment has `ANTHROPIC_IDENTITY_TOKEN_FILE`, `ANTHROPIC_FEDERATION_RULE_ID`, `ANTHROPIC_ORGANIZATION_ID`, `ANTHROPIC_SERVICE_ACCOUNT_ID`, and `ANTHROPIC_WORKSPACE_ID` in place. Kubernetes handles its own half: the `serviceAccountToken` projection rotates the JWT at the mount path before `expirationSeconds` elapses. Since the SDK goes back to that file for each exchange, it picks up the rotated token.